**Q: I administer Claude Code for a large team, and our plugin rules aren't behaving on one engineer's machine. Where should I start looking?**

Check four symptoms first. They all concern managed settings, the policy your organization delivers to each machine.

1. **The managed file didn't parse.** With invalid JSON in `managed-settings.json`, Claude Code refuses to start and prints an error naming the file. A file that parses but has one invalid entry keeps its other policy.
2. **The managed source didn't load.** Run `/status` inside Claude Code in a terminal and look for `Enterprise managed settings` among the setting sources.
3. **A marketplace is reported as `blocked by enterprise policy`.** Find the setting behind the message.
4. **A plugin disabled in `~/.claude/settings.json` still loads.** Another settings source re-enabled it, and `/plugin` and `claude plugin list` name that source.